Helen leads a small engineering team and knows her Zoom project touches sign-in, meetings and notifications. What she lacks is an order of work.

The Query Routing Playbook in the partner-built Zoom plugin for Claude, a reference file of the `zoom-general` skill in Anthropic's knowledge-work-plugins repository, sets out how skills are sequenced:

1. Start with `zoom-general` for triage and architecture.
2. Add `zoom-oauth` if any protected resource access is required.
3. Select one primary runtime/API skill: `zoom-meeting-sdk`, `zoom-video-sdk` or `zoom-rest-api`.
4. Add event/media skills (`zoom-webhooks`, `zoom-websockets`, `zoom-rtms`) based on requirements.

A fifth step says to keep the chain minimal. If Helen needs embedded meetings and has a server-side event endpoint, her case matches the playbook's handoff example, whose `execution_order` is `zoom-general`, `zoom-oauth`, `zoom-meeting-sdk`, `zoom-webhooks`.